# Evidence Before Repair: How a Preserved-Thinking Audit Reaches Its Conclusions

An audit of preserved thinking on the Claude API works with evidence of unequal strength. On models that run the check, such as Claude Fable 5.2 and Claude Sonnet 5.5, each `thinking` block's `signature` records the `system` prompt, `tools` and earlier messages that produced it. Rewriting any of them later invalidates the block.

The first evidence is client-side: a pair diff compares consecutive requests, and reading the code yields leads. A diff only sees what was captured. It cannot inspect media bytes behind a URL, it misses edits in a part of the request the capture left out, and it may flag a change that the API tolerates. The API's response has none of these weaknesses, so it alone is ground truth.

That response is meaningful only when the replay is faithful. `system`, `tools` and `messages` go out exactly as production sent them. Changes are confined to fields outside the compared prefix: the beta header `thinking-binding-controls-2026-08-01`, `block_binding`, `max_tokens`, `stream`, `tool_choice` and the thinking configuration.

Each diff verdict and each confirmed lead is then written down with four items: the `pattern` (the cause as the API words it), the place in the code, the traffic class affected, and whether the edit is deliberate or accidental.

The last item selects the remedy. An accidental edit, such as an unneeded timestamp in the system prompt or a plugin arriving inline on the second request, is deleted. A deliberate edit, such as a compaction the product depends on or a user-invoked reset that begins a new conversation, is replaced by its append-only form. Where no such form exists yet, the edit is measured and a decision is made.